`/v1/messages` is the Messages API endpoint, and it is the one endpoint listed for the data handling eligibility of Claude's citations feature. Citations returns the document passages that support Claude's claims. On `/v1/messages` the feature is eligible for HIPAA readiness and for zero data retention (ZDR), with ZDR restrictions applying to Covered Models.